**The "Unknown hook event" dialog at Claude Code startup**

Seeing `Unknown hook event "PreSkillShellCommand" was ignored` at the start of every interactive terminal session means a settings file lists a hook event that the installed Claude Code predates. Version v2.1.331, for example, shows this warning dialog. The named event checks shell commands that run during skill loading, and support for `PreSkillShellCommand` requires v2.1.332 or later, so the update belongs before the settings change.